**Which Claude Code policy keys depend on where they are set?**

Controlling sign-in, gateway login, or policy delivery itself in Claude Code involves keys that are bound to certain managed sources, so check a key's Scope line in the settings reference before choosing how to deliver it. For sign-in, the keys are `enforceAnthropicSignIn` and `allowedAdminConsoleOrgUUIDs`. Gateway login involves `forceLoginGatewayUrl`, `gatewayInternalNetworks`, `inferenceIdpOidc`, and `forceLoginMethod` when its value is `"gateway"`. The three delivery controls are `managedSourcesBehavior`, `policyHelper`, and `wslInheritsWindowsSettings`.